# A conversation about changing the rules mid-chat

*Two developers discuss a recipe assistant built on the Claude Messages API.*

**Ines:** Ten turns in, the user switches on "brief mode". From then on I want replies with no introduction. Do I rewrite `system`?

**Tomas:** The top-level `system` field is for instructions that hold from the first turn. In Ruby it's `system_`, and in C# or Go it's `System`. Yours starts later, so if your model supports mid-conversation system messages, add one right after the user's turn:

```python
messages.append({"role": "user", "content": "How long do I rest the dough?"})
messages.append({"role": "system", "content": "Give a direct answer with no preamble."})
```

**Ines:** Does it count for less than the top-level field?

**Tomas:** No, the authority is the same. It also doesn't invalidate the prompt cache for the ten turns before it. Keep it in that spot in every later request, and check the placement rules for these messages.

**Ines:** I used to skip introductions with a prefill, a final `assistant` message that Claude continues.

**Tomas:** Only Claude 4.5 and earlier models take those. The replacement is asking in the system prompt for a direct answer, or describing the format you want there. The difference is that an instruction doesn't guarantee how the reply begins, so your code has to examine the text.

**Ines:** I'll read the second block then, after the thinking.

**Tomas:** Don't rely on position. `claude-opus-5-6`, for one, might skip thinking on an easy question and send only a `text` block. In the Python SDK, select by `type`:

```python
text = next(
    (block.text.strip() for block in message.content if block.type == "text"), None
)
```

Then test the trimmed value against what you expect.